**I step away from my desk a lot. Can Claude Code respond to messages that come in through Telegram while I'm gone?**

The Claude Code feature for this is Channels. It forwards Telegram, Discord, or iMessage into a Claude Code session so that Claude reacts to those messages while you're away.

Channels is distinct from Remote Control, another Claude Code feature for time away from your desk. Remote Control connects claude.ai/code or the Claude app for iOS and Android to a session running on your machine. When the messages you want Claude to act on come through Telegram, Discord, or iMessage, Channels is the one that fits.